**How `summarize_entity(name)` gathers its excerpts**

`summarize_entity(name)` is the Python function in the Claude Cookbook guide "Knowledge graph construction with Claude" that asks `claude-sonnet-5-5` for an entity profile. It takes only a name and reads two module-level objects created earlier in the notebook: the NetworkX graph `G` and the `documents` list. It looks up the node's `source_docs`, selects each document whose title appears there, and writes each one as its title in square brackets followed by its text.

```python
def summarize_entity(name: str) -> EntityProfile:
    # Reads module-level G and documents built earlier in the notebook.
    docs_with_entity = G.nodes[name]["source_docs"]
    excerpts = "\n\n".join(
        f"[{d['title']}]\n{d['text']}" for d in documents if d["title"] in docs_with_entity
    )
```